Making a share link for a mind map, removing one, and seeing who the collaborators are each have their own tool when an AI assistant works with MindMeister. Links are made with `mm_share_links_create` and removed with `mm_share_links_delete`, while `mm_collaborators_list` lists collaborators. All three come from the MindMeister MCP server, available through MindMeister's Claude plugin.